# Worked example: checking a box on a non-fillable PDF form

Suppose page 2 of a PDF form has a checkbox labeled "Yes" that should be checked if the user is over 18, and the PDF has no fillable fields. The PDF skill in the research-agent demo of the anthropics/claude-agent-sdk-demos repository handles this case in its FORMS.md through an entry in the `form_fields` list of `fields.json`, the file that describes where data goes:

```
{
  "page_number": 2,
  "description": "Checkbox that should be checked if the user is over 18",
  "entry_bounding_box": [140, 525, 155, 540],
  "field_label": "Yes",
  "label_bounding_box": [100, 525, 132, 540],
  "entry_text": {
    "text": "X"
  }
}
```

A checkbox uses the same six keys as any other field entry: `page_number`, `description`, `field_label`, `label_bounding_box`, `entry_bounding_box` and `entry_text`.

Read the boxes in [left, top, right, bottom] order. The label box runs from left 100 to right 132 and contains the word "Yes". The entry box runs from left 140 to right 155 and sits over the small checkbox square. FORMS.md says that the entry box must target the square and not the label text, and that the label and entry boxes should not overlap. The text "X" is what checks the box.

The entry is then verified on a validation image, a page image on which entry areas appear as red rectangles and labels as blue ones. FORMS.md tells Claude not to proceed without visually inspecting these images. For this checkbox, the red rectangle must be centered on the square and the blue rectangle should cover "Yes". The general rules apply too: red rectangles must cover only input areas and contain no text, while blue rectangles should contain label text.